**Which rate applies to thinking tokens on the Claude API, input or output?**

The output rate applies once, and the input rate can apply afterward. Thinking tokens are billed as output tokens a single time, when Claude generates them. What follows depends on the model. On models that keep previous thinking blocks, such as Claude Opus 4.5, Claude Sonnet 4.6 and Claude Haiku 5.5, the kept blocks become part of the conversation history, so later requests bill them as input tokens like the rest of that history. On a model that strips them, such as Claude Haiku 4.5, the blocks are not carried into later turns' input by default.